**Getting invoiced in another currency for a Claude plan**

Someone who wants invoices for a web-purchased Claude Pro, Max, or Ultra plan to arrive in a different currency has to let the existing subscription finish first. That means setting the plan to cancel when its current term closes and waiting out the remainder of the term. Only after the term is over does the person buy Pro, Max, or Ultra again, on the currency terms offered to new subscribers in their region. This cancel, wait, and re-purchase sequence is how the subscription currency is changed.